**Speed is everything for my research bot, so `low` effort beats any prompt wording, no?**

On speed and cost, yes; on quality, no. Anthropic compared the two on a single Claude Opus 5.5 agent. Going from `medium` (the default) to `low` effort saved more time and money than adding the "Time matters here" sentence and an elapsed-seconds clock such as `[elapsed 252s]`, but it gave up more score.

On DRACO, a deep-research benchmark scored from 0 to 100, `low` made the typical task 84% shorter and landed 13.3 points under `medium`. Staying at `medium` and adding the sentence and clock scored 9.2 points higher than `low` did on the same benchmark.